The Claude Code engine of an SSH remote session can be ended by Claude Desktop after certain managed configuration changes, such as a new inference provider. To continue the work with the new settings, the user opens the session. An administrator who needs to be sure that an engine has stopped should end the engine manually.